**If I approve a connector through the Admin API, what settings does it get? I'd assumed it would stay locked down until I assign it to roles.**

It doesn't wait for a role assignment. Approve Connector Request, in the beta Connectors API for Claude Enterprise organizations, enables the connector exactly as an owner would by enabling it in claude.ai with no options. The Connector takes the directory listing's name and URL, has no managed sign-in, and has no RBAC Role assignment. As a result, members whose role grants all connectors can use it at once. Keep that in mind before calling `POST /v1/organizations/connector_requests/{directory_connector_id}/approve`: access is not limited to the members who asked, since anyone with a role that grants all connectors gets it immediately.